Teachers using a curriculum planning tool filed what looked like a bug. Asked which week a unit on fractions starts, the assistant replied in one line. Asked how to restructure the term for a mixed-ability class, it produced several screens of text. The developer suspected a broken setting.

This variation is how Claude Opus 4.8 works. The model has no fixed default verbosity. It estimates how complex a task is and sizes the response to match, so simple lookups usually get shorter answers and open-ended analysis usually gets much longer ones. The fractions date is a lookup, and the term redesign is analysis. If the teachers find that range useful, nothing needs changing. If the product depends on a certain style or length of output, the developer might need to tune the prompt to ask for it.